**Why one Claude model can hold different amounts of text in different products**

A subscriber who moves between Claude chat, Claude Cowork and Claude Code may find that the same model fits 500K tokens in the first, 200K in the second and as many as 1M in the third. Those are the figures for Claude Opus 4.6, whose 1M figure depends on choosing `claude-opus-4-6[1m]` through `/model` (Pro users also need usage credits enabled). The limit that changes is called the context window. For Pro, Max, Ultra, Team and Enterprise users, finding its size means checking both the model and the product being used.